**Do you need Node.js or the CLI?**

If your goal is to run the `claude` command in a terminal, a separate install of the Claude Code CLI is required, and installing the desktop app does not take its place. If you only plan to work in a graphical window, you can skip both Node.js and the CLI. Claude Code is already part of the Claude desktop app, ready to use from the Code tab.